**Q: I assumed month-end-prep shows the close as a visual page by default, on top of the spreadsheet and PDF. Correct?**

A: Yes. Besides exporting the xlsx and PDF, the `month-end-prep` skill in Anthropic's Small Business plugin tells Claude to deliver the close as a page. The format follows the `Output preference` stored in the owner's `## Business context` block, and the skill says never to default to a markdown file. The default is a visual artifact, an HTML page in the house style. It adds to the chat summary and the files and never replaces them. A stored preference of "Best for skill" also produces the visual artifact, because the close is reviewed on screen before the packet goes to the accountant.